Four things can happen to Claude API span export that admins may want to hear about without opening the Console: a colleague adds a new endpoint, someone alters where an existing one sends or what it sends, deliveries fail repeatedly, or the API turns the endpoint off. For each of these, the organization's admins can get a message through the email notifications for OpenTelemetry destinations.